The comparable companies table in the report template of Anthropic's initiating-coverage skill (equity-research plugin, anthropics/financial-services repository) gives each company one row. Its columns are company name, ticker, market cap in $B, EV/Revenue for two estimate years, EV/EBITDA for the same two years, revenue growth and EBITDA margin. EV stands for enterprise value, and the template labels the estimate years 2024E and 2025E. Peers come first, shown as placeholders Peer A through Peer D, and the covered company takes the last row.